**Are there worked examples of custom vertical components in anthropics/commerce-agents that I can read before writing mine?**

There are seven presentation extensions in the repo, each adding a vertical-specific UI component, spread over three example verticals. Travel has two: `examples/travel/api/itinerary.py` and `examples/travel/api/occupancy.py`. Telecom also has two: `examples/telecom/api/plan_matrix.py` and `examples/telecom/api/plan_mix.py`. Entertainment has three: `examples/entertainment/api/venue_map.py`, `examples/entertainment/api/hold_view.py` and `examples/entertainment/api/event_pacing.py`. To see how an extension is then wired into an agent through `extra_presentation_tools`, read `examples/travel/api/main.py`.